**formio-angular-resources**

formio-angular-resources belongs to the skill library of the Form.io plugin for Claude, where it is described as an "Angular-explicit extension sub-skill." It adds, regenerates or repairs one resource NgModule (an Angular module) in an Angular workspace. There is a precondition: the workspace's `AppModule` must already have `FormioAppConfig` wired. Its scope is a single resource NgModule in a workspace that meets that condition.